**`thinking: {type: "disabled"}` on Claude Sonnet 5**

This Claude API setting turns thinking off entirely for Claude Sonnet 5:

```text
thinking: {type: "disabled"}
```

It has to be passed explicitly, since Claude Sonnet 5 runs adaptive thinking whenever a request has no `thinking` field. Disabling is not the only path for teams arriving from a thinking-off setup on Claude Sonnet 4.6. The recommendation for them is to try Claude Sonnet 5 with thinking on and a lower level of the effort parameter, the control that trades capability for speed and cost.